**I set my AWS profile name in Claude Desktop, picked Bedrock Mantle, and it looks like the profile isn't used. Bug?**

No, that is expected. In Claude Desktop on 3P (third-party inference), `inferenceBedrockProfile` sets the AWS named profile that supplies inference credentials. It is a string key, labeled **AWS profile name**, and has been available since version 1.2581.0. The Bedrock Mantle provider ignores it, because Mantle has no named-profile support and authenticates with a bearer token rather than the AWS SigV4 credential chain.

Mantle reuses the `inferenceBedrock*` key names, but only `inferenceBedrockRegion`, `inferenceBedrockBearerToken` and `inferenceBedrockBaseUrl` apply. Supply your Amazon Bedrock API key as the bearer token, or use a credential helper (`inferenceCredentialHelper`) that prints it at runtime.